# Four moves compared when comments will not load

Suppose the Security posture page in claude.ai shows "This attestation may have a comment that couldn't be loaded" while you are trying to renew an attestation, a value saved on a control. The table weighs the moves that members tend to consider.

| Move | What it can achieve | What it cannot do, or what it costs |
| --- | --- | --- |
| Reload the page | It can end the message when the comments failed to load only for you. | It might change nothing when a stored comment cannot load. |
| Ask another member who can attest whether they see the message | It helps tell the two causes apart, since a colleague might load the page normally when the failure is yours alone. | It does not reveal which comment is failing, and neither does the page. |
| Keep the same value instead of changing it | Nothing: renewing and switching values are refused alike. | The attestation stays as it was, and its end date does not move. |
| Clear the attestation | It might not end the message. | The comment, visible or not, is irreversibly deleted, an attestation in effect ends, and attesting on the control again is not always offered. |

The reach of the second cause comes from how loading works. The page fetches all of an organization's comments together, so one comment that cannot load produces the message for every member.

Start with the reload. If the message remains, contact your Anthropic account team and leave the attestation uncleared.